**Q: My first message in a Claude Desktop SSH session paused on "Setting up your MCP servers", then said it went without them. Should I just resend right away?**

Not yet. Let Claude finish responding first, and then resend the message if you need the servers.

In Claude Desktop 4.4212.0 or later with the device's OpenSSH client, the first message can be held for up to ten seconds, showing `Setting up your MCP servers on <host>…`, for the local servers you added under **Settings > Developer**. When the engine (Claude Code on the host) doesn't receive them within that time, you see `This message went without your MCP servers. If you need them, send it again once they're connected.`